**Full handoff report and weekly digest compared**

The report template of the `oncall-handoff` skill, in the claude-tag-oncall plugin of anthropics/claude-tag-plugins, has two forms. The full report goes to the incoming oncall engineer. The weekly digest is a compact variant for a broad audience.

| | Full report | Weekly digest |
|---|---|---|
| Length | Two phone screens | One screen |
| Layout | Five sections, fewer on a quiet window | Grouped by service, not by category |
| Names | Outgoing and incoming engineers named in the header | No customer names and no individual names |

The naming rule is a sharp difference. The digest leaves out both customers and individuals, so its sample lines speak of services such as checkout-api, payments-worker and search-svc. The same writing rule covers restricted incident channels: the writer links to such a channel and does not quote from it.

Linking is otherwise generous. The template wants a link on whatever a reader might open, and it lists incidents, threads, monitors, changes and tickets. In the full report, incident blocks, open items and alerts-table rows each point to the Slack thread in which they were handled, adding the incident channel if there is one. The digest's sample lines link a rollback, an open change and a threshold proposal, and the digest ends with a link to the full report.

Quiet periods shorten the output. A section with nothing in it is dropped, and "None" and "N/A" are never written. In the sample digest, a service with nothing to report gets a single line:

```
- **search-svc** — quiet.
```